"I only want it turned up for this one debugging job," says Diego, a game developer chasing a physics glitch with Claude Code. His colleague Lena wants the opposite: a level that sticks to the model she uses, so she doesn't have to choose it again.

Claude Code has a separate control for each of them. Both set the effort level, a named level such as `high` or `xhigh` at which a model runs. Sonnet 5, for example, defaults to `high`.

The `--effort` flag sets a level for a single session, which suits Diego's one-off job. The `/effort` command saves a level per model, which is what Lena is after. She could also write a per-model level into `~/.claude/settings.json` herself:

```json
{
  "modelSettings": {
    "claude-sonnet-5": { "effortLevel": "xhigh" }
  }
}
```